For months, a financial-modeling assistant was configured with nothing but a model name. Now its developer wants to control how hard the model works and where inference runs, and he finds no top-level setting for either.

In Claude Managed Agents (beta), the agent's required `model` field takes two forms. The short form is a model ID string such as `"claude-opus-5-6"`. The long form is an object, with the ID under `id` and the settings `speed`, `effort` and `inference_geo` beside it. In the Python SDK:

```python
agent = client.beta.agents.create(
    name="Modeling Assistant",
    model={
        "id": "claude-opus-5-6",
        "speed": "standard",
        "effort": "high",
        "inference_geo": "global",
    },
)
```

The string is enough when only the model needs naming. Switching to the object gives this developer a place for the effort level and the inference geo.